Very short gaps and very long gaps lead to the same caching choice on the Claude API. When requests are seconds apart, paying for a longer lifetime adds cost: with no pauses, the shorter one was cheaper by about 15% to 18% on Claude Opus 5.5 and about 19% on Claude Sonnet 5.5. When roughly 60% or more of pauses beyond 5 minutes also outlast an hour, those long gaps expire both lifetimes, and the 1-hour one re-writes the prefix at a higher price. For both patterns, on any model, use the 5-minute default prompt cache.